**Does Claude need some special schema format, or will regular JSON Schema work?**

Regular JSON Schema is the format. Structured outputs on the Claude API, which make Claude's responses follow a schema you supply, support standard JSON Schema. Two kinds of restriction apply: the API has JSON Schema limitations, and it has complexity limits. An existing schema has to fit within both, so being valid JSON Schema isn't enough on its own.

For JSON outputs, the schema goes in `output_config.format`. You can also describe the structure as a type in your language and let an SDK produce the schema. SDKs treat it differently: TypeScript's `zodOutputFormat()` transforms the schema, while the Java SDK's local validation rejects constraints that the API doesn't support.